Install your own Linear workspace immediately after the server starts, and confirm that the log names it: the Claude Managed Agents Linear quickstart gives this instruction because the first install owns the bridge while `LINEAR_ALLOWED_ORG_IDS` is unset. Any different workspace that installs afterwards receives a 403, has its token revoked and has its webhook events ignored. The fail-closed design guards against a stranger adding the agent to a workspace they administer and running sessions on your Anthropic credentials, a risk that exists because `/oauth/authorize` requires no login.